**Opening an OAuth-protected MCP server to self-hosted agents**

An organization that wants agents from a self-hosted Claude Managed Agents deployment to call its MCP server with access tokens has work to do in two places, because both the OAuth authorization server and the MCP server need setup. The tokens come from a trade: the deployment signs a JWT and exchanges it at the authorization server. That signed JWT is called a workload authorization grant.